Picture a coding agent on the Claude API that has to open a source file, change a function in it and add a new test file. Claude requests each view, edit and creation as a tool call, and code supplied by the developer carries the operation out. A reference implementation of that code comes from Anthropic. The client-side tool that Anthropic defines for this kind of file reading and editing is the text editor tool.